# Questions and answers: unexpected text in a Claude Code subagent report

A subagent is a Claude Code worker that completes a delegated task in its own context and reports back. Its report sometimes contains text that Claude Code added.

**Why does the report open with a warning about switching models?**

```text
⚠ This agent switched to <model> because its earlier model could not be used.
```

The subagent finished on a fallback model. With a fallback model chain configured, a failure that the chain covers, such as an unavailable model, doesn't end the run. Claude Code switches the subagent to the first model in the chain that accepts the request.

**Why is there a stray backslash in a tag or a line?**

Claude Code scans the final report before Claude reads it. Text mimicking Claude Code's own output, like a `<system-reminder>` tag or a line opening with `Human:` or `Assistant:`, gets a backslash so that it reads as plain text instead of passing for conversation.

**What is the line beginning `[harness: subagent output matched instruction-shaped pattern(s):`?**

The same scan prepends it when a report imitates a tag like `<system-reminder>` or names permission settings such as `bypassPermissions` or `--dangerously-skip-permissions`. Text that mentions a permission setting is not itself modified.

**Why does a note say the subagent was cut off?**

A foreground subagent, which blocks the conversation until done, was interrupted by a rate limit, overload, or server error after writing some text. The Agent tool returned that partial output along with a note that the task is unfinished.

**Why did I get `Agent terminated early due to an API error` and no output?**

The foreground subagent had produced nothing, or only tool calls, when the error hit. The error detail follows the message.